To show how a documentation agent gets generated, plugin-dev's AI-Assisted Agent Generation Template starts from this request to Claude:

```
Build an agent that writes and updates API documentation. It should analyze code and generate clear, comprehensive docs.
```

The described result is an agent file whose trigger description is prose and whose body, under the heading "When to invoke", covers generating docs proactively after new API surface as well as handling explicit doc requests. The template gives this sample agent the identifier `api-docs-writer`.